**How Anthropic Sandbox Runtime Reads a Filesystem Path**

Anthropic Sandbox Runtime (srt) restricts what a process may read and write through four lists: `denyRead`, `allowRead`, `allowWrite` and `denyWrite`. On every platform an entry may be absolute, such as `/home/user/.ssh`, or relative to the current working directory, such as `./src`. A `~` expands to the user's home directory.

The characters `*`, `?`, `[` and `]` are glob syntax, yet real directories can carry them in their names, as `[WIP] project` does. srt therefore gives such an entry two readings. It is a pattern, and it is also the path it spells when the part holding those characters exists on disk. With a folder `/work/[WIP] project` present, `/work/[WIP] project/**/.env` is both the pattern as written and the pattern `**/.env` beneath that folder. A deny covers every reading, and an allow allows every reading.

Existence is checked when the command is wrapped, meaning prepared to run in the sandbox. A folder created later counts from the next command on. Windows looks at `initialize()` instead, so there a new folder counts from the next `initialize()`.

What qualifies as existing depends on the kind of entry. For a deny, a symbolic link of that name is enough, and so is a path that cannot be looked at. Beneath a directory that cannot be searched at wrap time, an ordinary pattern such as `/locked/*.pem` is also taken for the path it spells and denied like any path there that cannot be looked at. For an allow, the path has to be there as itself: if any component, from the first one with such a character on, is a symbolic link, the entry is a pattern only.